**Our working group agreed to sponsor my MCP proposal, but I still can't open pull requests on the spec repo. Do I have to go to the Core Maintainers myself?**

No. In the last step for a Model Context Protocol (MCP) Specification Enhancement Proposal (SEP), it is the SEP's sponsor that brings it to the Core Maintainers for review, following the SEP workflow.

By this stage an author should be a member of the working group and have access to open pull requests on the specification repository, which is limited to members of the `modelcontextprotocol` GitHub organization (see the Member role on the contributor ladder). Lacking that access doesn't stop you: the working group's leads open the pull request instead.